A network engineer at an insurance firm is writing routing rules for the proxy that will sit in front of Microsoft Foundry. He needs to know which path the Claude Office add-in will call and what credential will arrive with each request.

Once the manifest parameter `azure_base_url` holds the proxy's base URL, the add-in's Foundry direct connection sends every Foundry request to a new address:

```
Without it: https://<resource>.services.ai.azure.com/anthropic/v1/messages
With it:    <azure_base_url>/v1/messages
```

The credential and headers are the ones the add-in would send to the Foundry resource. With an API key, the proxy receives the key as `x-api-key`. With keyless sign-in, where each person authenticates individually, it receives that user's Microsoft Entra ID token as `Authorization: Bearer`. His rule therefore matches `/v1/messages` under the base URL and handles whichever credential the deployment uses.